Chaining is how a Claude Managed Agents (beta) session handles several outcomes, each being a description of finished work plus a grading rubric. The session runs one outcome at a time, so the client sends them in sequence. It sends the first `user.define_outcome`, waits for that outcome's terminal `span.outcome_evaluation_end`, and only then sends the next. An evaluation that ends in `needs_revision` is not terminal and gives no go-ahead. A chained event sent while the session sits at `requires_action` or `budget_reached` is rejected with a 400.